`get()`, `post()` and the client's other HTTP methods in the Anthropic Rust SDK (in beta) call endpoints for which the SDK has no dedicated method. You pass the endpoint's path, and you can attach a JSON body with `json_body()`. The example below uses a placeholder path, builds the body with the `json!` macro, and reads the response as a `Value`.

```rust
let body = json!({ "name": "my-widget" });
let widget: Value = client.post("/v1/widgets").json_body(&body).await?;
```